A file that has been modified since Claude's earlier read doesn't get marked as read in a TypeScript Agent SDK session. Claude Code checks the file on disk against the timestamp the application supplies, an integer count of milliseconds since the epoch such as `Math.floor(stat.mtimeMs)` captured at the original read, and leaves the file unmarked when it changed later. The caller can't detect this from the promise, which resolves whether the file was marked or skipped. That timestamp is the `mtime` parameter of `seedReadState(path, mtime)`, which needs SDK v0.2.83 or later.